**Q: I wrote a hook callback, but I have no idea where it gets plugged in. What shape does the Claude Agent SDK expect?**

Pass it in the `hooks` field of your agent options. That's `ClaudeAgentOptions` in Python and the `options` object in TypeScript. The `hooks` value is a dictionary in Python or an object in TypeScript, structured like this:

- Keys are hook event names, such as `'PreToolUse'`, `'PostToolUse'` and `'Stop'`.
- Values are arrays of matchers. Each matcher holds an optional filter pattern and your callback functions.

The callback therefore sits inside a matcher, inside an array, under an event name. In TypeScript:

```typescript
import { HookCallback } from "@anthropic-ai/claude-agent-sdk";

const myCallback: HookCallback = async (input, toolUseID, { signal }) => {
  return {};
};

const options = {
  hooks: {
    PreToolUse: [{ matcher: "Bash", hooks: [myCallback] }]
  }
};
```